The `compose` directory is where the new release of self-hosted Claude Managed Agents keeps its Docker Compose files, one level down, and paths inside containers change as well. This affects upgrades from 0.15.0 or earlier where you added your own Compose files or mounts. Edit the new `.env`, `compose.config.yaml` and Compose files as follows, or the server can't find your files:

| Item | Old | New |
| --- | --- | --- |
| Relative paths in your Compose files (example) | `./bin` | `../bin` |
| Server's service in your Compose files | `cma-onprem` | `cma-server` |
| Container paths under `/etc` | `/etc/cma-onprem/` | `/etc/cma-server/` |
| Container paths under `/run` | `/run/cma-onprem/` | `/run/cma-server/` |